**Can I supply my own access tokens, and will the SDK cache them?**

*We already have code that fetches Google tokens. I'd like to plug it into the client for Claude Models on Google Cloud (Anthropic managed), and I assume it's called once at startup.*

You can plug it in as a token provider, a function or token source that returns an access token. The client asks it for a token on every request, though, so caching and refreshing are up to you. Go differs: its client caches the token until expiry.

Pass it at client creation under these names:

| SDK | Option |
| --- | --- |
| Python | `token_provider` |
| TypeScript | `bearerTokenProvider` |
| C# | `GoogleCloudClientOptions.TokenProvider` |
| Go | `TokenSource` |
| Java | `.bearerTokenSupplier()` |
| PHP | `tokenProvider` |
| Rust | `Auth::token_provider()` |